**Outcome evaluations with Managed Agents async tools**

An outcome evaluation in a Claude Managed Agents session with async tools waits for one of two conditions: no script is open, or a stop ends the turn. Async tools are the setting, chosen at creation with `async_tools={"type": "enabled"}`, that lets the agent keep working while its calls run. As long as a script that the agent started stays open and the turn hasn't been stopped, the evaluation is held back.